Staying within token limits is the reason Anthropic's clinical-trial-protocol skill generates only Sections 8-11 of a protocol during its operations and statistics stage. That stage also needs the user to take part, since the sample size calculation is interactive and depends on user input. The subskill with these two properties is Step 4, defined in `04-protocol-operations.md` in the anthropics/life-sciences repository.